Claude Cowork is presented by Anthropic as a way to hand off first-pass contract review. The user points Claude at a folder of inbound agreements and at their own playbook. Claude returns one memo per contract, in which each departure it identifies is cited to the relevant clause. Gaps that the playbook does not cover are marked for the user to review.